If the complaint is that a streamed Claude reply takes too long to finish once text has begun flowing, the relevant number is output tokens per second. If the complaint is the silence before any text appears, the number is time to first token. Claude Platform has a premium setting that addresses only the first of these: fast mode. It is compatible with streaming messages, where its gain is most visible, and it leaves the wait for the opening token as it was.